**Spending a budget of four breakpoints in a tool-using Claude agent**

An agent request to the Claude API is rendered as tools, then system, then messages. A breakpoint is a `cache_control` marker, and everything before it becomes a reusable prefix. One request may hold at most 4 of them, so placement is a small allocation problem.

Candidates are plentiful. The marker is valid on a tool definition, on a system text block, and on message content blocks of type `text`, `image`, `document`, `tool_use` or `tool_result`. A research agent written in Python might spend three:

```python
tools[-1]["cache_control"] = {"type": "ephemeral", "ttl": "1h"}
system[-1]["cache_control"] = {"type": "ephemeral", "ttl": "1h"}
messages[-1]["content"][-1]["cache_control"] = {"type": "ephemeral"}
```

The third line works when the newest block is a `tool_result`, which is typical mid-loop. Each marker also selects a lifetime and a write price. Without `ttl`, the entry lives 5 minutes and the write costs 1.25× base input; with `"ttl": "1h"` it lives an hour and the write costs 2×.

Markers cannot rescue an unstable front. If the agent calls `tools=build_tools(user)` and the set differs between users, the difference sits at position 0 and nothing is shared across users. A session or user ID formatted into the system prompt has a related effect, giving each user a prefix of their own.

Not every application needs this level of control. When one breakpoint at the end is enough, hand the placement to the API:

```python
client.messages.create(model=MODEL, max_tokens=1024, messages=messages,
                       cache_control={"type": "ephemeral"})
```

The top-level argument lands on the last cacheable block automatically.